**Preparing a user's question for comparison with stored chunks**

When a user submits a question, a retrieval-augmented generation (RAG) application for Claude has to turn it into numbers before matching it against the document chunks held in the vector database. The question goes through the embedding model that already processed those chunks, not a different one. The resulting vector is then scaled to a length of 1.0, the same normalization that the chunk vectors received. This normalized result, which the search compares with the stored vectors, is the query embedding.